**I've got solid streaming code for the Messages API. Live previews in Managed Agents use the same format, so I can just reuse it, right?**

Not unchanged. Live previews, the Claude Managed Agents feature that streams assistant text during generation, have their own wire format. The Messages API uses `content_block_delta`, whereas the delta type in a Managed Agents preview is `content_delta`. It sits inside an `event_delta` event:

```json
{"type": "event_delta", "event_id": "sevt_01abc...", "delta": {"type": "content_delta", "index": 0, "content": {"type": "text", "text": "Here is the summary"}}}
```

An accumulator that looks for `content_block_delta` will not match these events. Adapt it to read the text from `delta.content.text` and to key its buffer by `event_id` and `delta.index`. The Python, TypeScript and Go SDKs also include an accumulator helper built for this format.